A domain entry is a part of a Claude Tag bundle, the package of what Claude needs that gets attached to a Slack channel or workspace. It does one of two jobs: it lets Claude reach a service that needs no credential, or it blocks requests to a host. The blocking kind has a gap. Claude's fetch tool and plain HTTP requests follow the environment's network access instead of the block entry. Domain entries can be managed with the Claude Tag API, in beta on the Claude Enterprise plan.